**The Box plugin for Claude Code**

Box is one of the plugins listed in the Claude plugin marketplace on claude.com. Its listing sums up its purpose in one line: "Find, analyze and create with Box content in Claude." Box content here means the files, folders and documents that a user has in Box, and the plugin brings work on that material into Claude.

The listing names Claude Code as the place where this work happens. It says that users can work with their Box content directly from Claude Code, and the abilities it describes fall into two groups.

The first group concerns handling content and working with other people. According to the listing, a user can search files, organize folders and collaborate with their team.

The second group relies on Box AI, the AI capability that the listing names for working with what the content says. The listing gives three uses for it: answering questions, summarizing documents and extracting data.

Read against the tagline, file search corresponds most closely to "find," while the three Box AI tasks correspond most closely to "analyze." The listing ends its description with the phrase "without leaving your workflow," which expresses its central claim: these six activities are available from inside Claude Code, where the user is already working.